**First request after idle time is slow: what are my options?**

*Our Claude API support bot is snappy while busy, but after a lull the first reply drags. We already use prompt caching. What can we do, and is any of it free?*

Three options target that gap, the slow first request after a quiet spell:

- **Pre-warming** fills the cache before the real request arrives.
- **A longer cache duration (TTL)** keeps the cached prefix available for more time.
- **Keep-alive requests** use the cache during the lull so that it stays available.

None is free, since all three are billed. They serve the same purpose, so compare them as alternatives: write each one's cost next to the seconds it saves, and decide whether that first reply's wait justifies the spend.